An IT administrator at a university wants to see what each staff member did in Claude last Tuesday, and he wonders whether he can group the results in some way.

List User Activity, part of the Claude platform's beta organization Analytics API, answers the first half:

```
GET /v1/organizations/analytics/users
```

The endpoint returns per-user activity for a given day, so he asks about that one Tuesday. Results come with cursor-based pagination, which means a long staff list arrives in pages that he steps through with a cursor.

On grouping, his choice is narrow. The `BetaAnalyticsUserGroupBy` type defines the dimension by which user activity can be grouped, and it has exactly one value:

```
BetaAnalyticsUserGroupBy = "rbac_group_id"
```

Skill activity can also be grouped by `"product"` or `"user_id"`, but for user activity `"rbac_group_id"` is the only dimension.